"Use a different name on invoices" is a checkbox that an owner of a Claude Team plan can check when adding or updating the payment method in Organization settings > Billing. It makes invoices show a different name. The name and address on an invoice otherwise come from the organization's payment method at the time the invoice was issued. The change affects future invoices only, and this applies to Team plans purchased directly on the web.